**Silence in a channel that used to get answers**

For months, Claude answered untagged questions in the Slack channel where Lena's events team plans conferences. She returns for the autumn season, posts a specific request about the speaker list, and gets nothing back.

One possibility is that Claude Tag has stopped reading this channel. A direct mention resolves that case: when someone mentions `@Claude` in a channel it has stopped reading, Claude replies and starts reading the channel again. Lena might send:

```text
@Claude catch me up on this channel since Monday.
```

Untagged posts still depend on Claude's judgment afterward. Claude picks them up when it judges a reply is warranted, and it may not respond when a post doesn't specify a need or when a teammate has already claimed the task.